Helm and Docker Compose deployments of a Claude Enterprise MCP tunnel differ in one recurring task. The Helm chart schedules a renewal on its own, while a Docker Compose operator has to set up that schedule. The credential being renewed has a 90-day lifetime when the tunnel stack's setup component creates it, and its purpose is to identify your proxy to Anthropic. That credential is the server certificate.